Contract review, agreement drafting and document review for in-house legal teams all run with Claude as the reasoning engine at one legal technology startup. The same startup's engineers build and evolve their platform with Claude Code. A lawyer-turned-CTO founded the company, Wordsmith, which is one of the founder stories in Anthropic's Founder's Playbook.